Fallback credit tokens play no role in batch processing on Claude Platform, in either direction. A refusal inside a batch does not return a token, and a batched request does not redeem one. Fallback credit itself is a Messages API beta (`fallback-credit-2026-07-01`) in which a refusal hands back a `fallback_credit_token` that lowers the cost of retrying on another model, and that exchange happens only outside batches.